An energy utility's engineer adds another instance of the component that links its outage-reporting tools to Claude. The new instance never connects, yet the built-in diagnostic shows every check passing, and he is about to conclude that nothing is wrong on his side.

A clean result from the `doctor` command of a Claude Enterprise MCP tunnel client doesn't rule out every cause. Two conditions let each check pass:

- The tunnel is at capacity. A client refused at the limit waits and repeats `relay authenticated`, and its log shows `relay reports this tunnel at capacity` only in about the first minute of the wait.
- The log shows `exceeds limit 100`.

So when `doctor` passes and the client still doesn't connect, he checks for both cases in the tunnel client's log. If he finds the capacity line, he stops a tunnel client that he doesn't need.